A developer at a travel company has an agent halfway through a results page, and it needs to look something up on another site without leaving that page. He wants a second place to work and a handle for addressing it later. The Claude Messages API browser tool `new_tab` provides both: it opens a new empty tab and returns its tab_id, the string that identifies a tab.

The call appears as a `BrowserNewTabToolUseBlock` with `name: "new_tab"` and `toolset_name: "browser"`, and its `input` has the type `BrowserNewTabInput`. Because the tab starts empty, loading a page is a separate step. The `navigate` tool accepts an optional `tab_id` naming the tab to act on, so the returned value can direct a URL to the new tab. Later, `close_tab` closes the tab with a given tab_id.